**Detecting thinking blocks dropped for an account mismatch**

*Any way to see when the API throws away a Claude Fable 5.2 thinking block because a different account made it?*

There is, through a beta header. Thinking blocks from Claude Fable 5.2 and Claude Mythos 5.2 work only in the producing account or a linked account, and the API drops them for other accounts while letting the request succeed. Send the `thinking-binding-controls-2026-08-01` beta header and the response reports every such block in `input_transformations`, marked with:

```text
reason: "organization_binding_mismatch"
```

This reporting applies on two platforms: the Claude API and Claude Models on Google Cloud (Google managed). On those, inspect `input_transformations` for that reason value to spot the dropped blocks.